**Repeating an Import from claude.ai in Claude Desktop on 3P**

Import, the Claude Desktop on third-party (3P) feature that copies claude.ai chats and projects into the app, can be run more than once. Importing from claude.ai again does not create duplicates of what was already brought in. One side effect needs attention: any chats and projects that the user deleted in Claude Desktop since the earlier import come back with the new one.